**Claude Code is strictly a coding tool, right? I'd like to use it to edit essays, but I assume it will always behave like a programmer.**

That assumption is too narrow. Claude Code does start from standard instructions written for software engineering tasks, but a custom output style can give Claude a different role altogether. An output style is a set of instructions defining Claude's role, tone and response format for a session, and one you write yourself can make Claude a writing assistant for your essays, or a data analyst, for example. The built-in styles retain the software engineering instructions, so a custom style is the route for this.